**Q: I'm fairly new to all this. If our authorization server supports Client ID Metadata Documents for MCP, do we have to accept a document from anywhere, or can we be choosy about which domains we trust?**

You are allowed to be choosy. In the Model Context Protocol (MCP) authorization specification (2026-07-28), authorization servers MAY implement domain-based trust policies that decide which Client ID Metadata Documents they accept. Because the keyword is MAY, such a policy is permitted but not required, and the decision belongs to whoever runs the authorization server. The approach is described in Section 6.4 and Section 6.8 of the Client ID Metadata Document specification, so read those two before you write the policy.